**Is the connection up, and what is it costing?**

Partway through an afternoon, Ravi's request to pull a ticket from a remote service through Claude Code fails. He also suspects that some integrations he added months ago are taking up room.

His integrations are MCP servers, which connect Claude Code to external services and tools. Two commands answer his questions:

```
/mcp
/context all
```

`/mcp` shows the connection status of each server. `/context all` shows how many tokens each loaded MCP tool uses.

For a dropped connection, Claude Code reconnects to remote MCP servers automatically, and `/mcp` lets Ravi check where the ticket server stands. As for the old integrations, he can disconnect servers that he isn't actively using.